`medium` and `low` are the economical levels of the effort parameter, which tunes Claude's intelligence against token spend. On Claude Opus 4.8, `medium` is good for cost-sensitive use cases that need to cut token usage and can trade off some intelligence. `low` has a narrower role: reserve it for short, scoped tasks and for latency-sensitive workloads that are not intelligence-sensitive.